Ravi builds a scheduling product on the Claude API, and several of his customers bring their own AWS KMS keys. He tracks which key belongs to whom in a spreadsheet and plans to record ownership in the API later.

He has to record it at creation. The beta Create External Key endpoint (`POST /v1/organizations/external_keys`) registers a key as a config that workspaces attach to for encryption, and `user_profile_id` binds it to a user profile, which represents one customer:

```json
{
  "provider_config": {
    "kms_arn": "arn:aws:kms:us-east-1:111122223333:key/abcd1234-5678-90ab-cdef-000011112222",
    "type": "aws"
  },
  "user_profile_id": "uprof_01SDCCSbTxrXDpWc1phhtcfK"
}
```

`"type": "aws"` selects the provider and `kms_arn` holds the key's ARN. The binding cannot be changed, and a bound key attaches only to a Workspace with the same user profile. A key created without a profile can't gain one later, so Ravi omits the field only for his organization's own key, never a customer's.